On GitHub, the handles @clareliguori, @poita, @LucaButBoring and @CaitieM20 belong to Clare Liguori, Peter Alexander, Luca Chang and Caitie McCaffrey, in that order. Liguori and Chang come from Amazon Web Services, McCaffrey comes from Microsoft, and Alexander has no organization listed. All four serve initial terms as Leads of the Tasks and Events Working Group of the Model Context Protocol (MCP).